A front-end engineer, Yuki, is designing the "Where to?" field on a booking form. Some visitors will type a city, others an airport name, and frequent flyers will type a code. She wants one box that handles all of them and orders the suggestions sensibly.

In the Amadeus Travel Builder plugin for Claude, made by Amadeus, the matching component is `airport-city-search`. The marketplace listing says it is for writing application code for a unified airport and city typeahead on the Amadeus Travel Builder APIs. A typeahead is a search field that suggests matches while the person types. The keyword search runs across both airports and cities, by name or by IATA code, and the results are ranked by traveler traffic.

Because airports and cities are searched together, Yuki can build a single field instead of two separate ones.